When an uploaded plugin marketplace `.zip` cannot be validated at all, Validate Plugin Marketplace Archive (`POST /v1/organizations/plugin_marketplaces/validate_archive`) describes the problem in `manifest_error` and labels it with a stable identifier in `manifest_error_code`. The example report fills the pair as follows:

```json
"manifest_error": "manifest_error",
"manifest_error_code": "marketplace_sync_manifest_not_found"
```

The identifier shown, `marketplace_sync_manifest_not_found`, is one value among several, and the set can grow. Only Claude Enterprise organizations without HIPAA readiness enabled can call this Plugins API method; Claude Platform (Claude Console) organizations lack access.